Member sentiment, aggregated overall across a community of in-house counsel, is one input to a ranking of outside lawyers. Further inputs are each outside counsel's speaking engagements and content, interviews with outside counsel, evidence of expertise that outside counsel supply, and other internal datasets. The L Suite says that these together drive its proprietary ranking algorithm, the one behind TopCounsel, its Claude marketplace plugin for finding outside counsel.